Yuki is about to send her plugin to Anthropic's directory, the catalog users browse on claude.ai and in Cowork, and would rather learn about problems on her laptop than from a refusal.

Claude Code can test the plugin against directory rules locally. In her shell, with `./your-plugin` replaced by her plugin's path, she runs:

```bash
claude plugin validate ./your-plugin --profile directory
```

This finds problems that would get a submission refused. The `--profile directory` flag needs Claude Code v2.1.305 or later, so she checks her version first.

A clean result isn't the whole story. The command runs only a subset of Anthropic's directory checks, so Yuki also works through the plugin pre-submission checklist on claude.com before opening the developer portal at claude.ai/directory/manage.